**Get Chat Project Usage and Get Project Usage by ID prefix**

Get Chat Project Usage returns names for project IDs that start with `claude_proj_`. Its counterpart in the Claude Enterprise Analytics API, Get Project Usage, handles IDs that start with `chan_`, the prefix used by the new projects experience. Use them to name the claude.ai projects in a Usage and Cost Analytics API report grouped by project, which is in beta for Claude Enterprise organizations with access to project tags and shows IDs only.